**Computer use in Claude Cowork and Claude Code**

Computer use is a capability that users can enable in Claude Cowork and Claude Code so that Claude completes tasks on their computer. When Claude does not have access to the tools a task needs, it performs the task itself by pointing, clicking and navigating whatever is on the screen. With computer use turned on, Claude can open files, use the browser and run dev tools automatically, and Anthropic says no setup is required for these actions.